**How do I get a list of all the workspaces in my Anthropic org through the API?**

Send a GET request to `/v1/organizations/workspaces`. That is the List Workspaces endpoint of the Claude API, documented under the beta organization API, and it returns your organization's Workspaces as a paginated list.

```bash
curl https://api.anthropic.com/v1/organizations/workspaces \
    -H 'anthropic-version: 2026-10-21' \
    -H "Authorization: Bearer $ANTHROPIC_API_KEY"
```

Because you said "all", keep in mind that one call gives you one page, which holds 20 items unless you change `limit`. Archived Workspaces and the organization's default Workspace are also omitted until you turn on `include_archived` and `include_default`.